Every quarter, a construction firm's coordinator sets up a new board for each building site, edits a few descriptions and removes boards created by mistake. She wants to script the routine.

The asana-api skill's endpoint reference in anthropics/claude-tag-plugins lists the Asana REST API project calls. `GET /projects` lists projects by `workspace` or `team`, with a boolean `archived` parameter. `POST /projects` creates one, taking body `data` fields `name`, `workspace` (or `team`), `notes`, `public`, `color` and `default_view`. `PUT /projects/{project_gid}` updates a project and should send only the changed fields under `data`. `DELETE /projects/{project_gid}` deletes the project.

```
POST /projects
{"data": {"name": "Harbor Street site", "workspace": "WORKSPACE_GID"}}

PUT /projects/PROJECT_GID
{"data": {"notes": "Foundation work starts next"}}
```

The update carries only `notes`, since that is the single field she changed.